A QA engineer automates tests for a desktop floor-plan editor by letting Claude operate the mouse and keyboard. The tests have to drag a wall by pressing and releasing the mouse separately, keep a key pressed, move down a long panel, triple-click a label and pause while a render finishes.

The computer use tool version `computer_20250124`, released on the Claude API on February 24, 2025, added command options that map to these steps:

- `left_mouse_down` and `left_mouse_up` for the press and release
- `hold_key` for the held key
- `scroll` for the panel
- `triple_click` for the label
- `wait` for the pause

This tool required a beta header, with the value `computer-use-2025-01-24`. The bash and text editor tools released that day, `bash_20250124` and `text_editor_20250124`, needed no beta header, so the requirement applied only to the computer tool.